Bringing a claude.ai data export into Claude Desktop without manually downloading a zip became an option on 2026-08-18. Users in third-party (3P) deployments could instead authenticate to claude.ai and have their export fetched as part of the import. This sign-in choice was added to the import wizard in version 1.32885.1.